# Questions and answers: Claude Code on cloud providers and gateways, December 10–11, 2026

**Can people sign in to Vertex AI or Foundry from inside Claude Code?**
Yes, if the organization is managed in Anthropic's Enterprise Admin Console. Claude Code 2.1.345 (December 10, 2026) added Workforce Identity sign-in for Vertex AI and Microsoft Entra ID sign-in for Foundry to the `/login` command. This takes the place of gcloud or az.

**We run on more than one provider. How do we compare one model across them?**
Use `canonical_model` in the OpenTelemetry data. Version 2.1.345 added it to give a model the same name on every provider. The release also added each request's cost and context window size, and an event that reports plugins that don't load.

**How can our LLM gateway tell which Claude Code app sent a request?**
Read `cc_entrypoint` in `metadata.user_id`. Version 2.1.346 (December 11, 2026) added it to requests through an LLM gateway, and it holds the name of the Claude Code app in use. `CLAUDE_CODE_ATTRIBUTION_HEADER=0` omits it.

**What changed for Bedrock on AWS GovCloud?**
Where `ANTHROPIC_BEDROCK_BASE_URL` names the GovCloud host, 2.1.346 began showing long file writes as they are made.

**How do we turn off the two 2.1.346 behaviors?**
Each has its own variable, set to `0`:

```bash
# Leave cc_entrypoint out of gateway requests
export CLAUDE_CODE_ATTRIBUTION_HEADER=0
# Stop showing long file writes live on Bedrock GovCloud
export CLAUDE_CODE_ENABLE_FINE_GRAINED_TOOL_STREAMING=0
```